**Profile read access in the Anthropic Sandbox Runtime (srt) Windows sandbox**

Installing the alpha Windows sandbox of Anthropic Sandbox Runtime (srt) makes parts of the user profile readable to sandboxed commands: the directories where per-user tools install themselves, such as `AppData\Local\Programs`, `AppData\Roaming\npm`, `go` and `.nuget`, and the configuration files package managers read. Tools installed under the profile then run, and npm, pip, NuGet, Maven, Gradle and git find their configuration, including the sign-in for a private package feed. Documents, desktop, downloads, projects and other applications' `AppData` data remain unreadable, and a list of credential stores is denied outright.